**Trading Comparables in the Initiating-Coverage Skill**

Anthropic's anthropics/financial-services GitHub repository has an equity-research plugin with a skill called initiating-coverage. Its reference file `valuation-methodologies.md` describes trading comparables, or "trading comps", as valuing a company by how similar companies are valued in the public markets. The result reflects current market sentiment and relative valuation.

The method has six steps: select comparable companies, gather financial information, calculate valuation multiples, analyze and select multiples, apply the multiples to the target company, and select the appropriate multiple.

Selection comes first. Being in the same industry or sector is the primary criterion. The other criteria are a similar business model and revenue streams, comparable size by market cap and revenue, a similar growth profile and margins, and similar end markets and geographies. A typical universe begins with 8-15 companies, drops those with unique circumstances, and settles on a final set of 5-10.

For those companies the analyst collects the current stock price and shares outstanding, the latest fiscal-year financial statements, historical growth rates, and next-year estimates from consensus. These inputs feed three market metrics:

```
Market Cap = Share Price × Shares Outstanding
Enterprise Value = Market Cap + Debt + Minority Interest + Preferred - Cash
Net Debt = Total Debt - Cash & Equivalents
```

Multiples are then calculated over two periods. Last Twelve Months (LTM) is the historical basis, and Next Twelve Months (NTM) is the forward-looking one. The reference prefers NTM.